Two copies of a moving-company quote assistant run identical application code against Claude on Amazon Bedrock (`bedrock-runtime`). One container was rebuilt with the newest packages, and the other pins an older Anthropic SDK. Esra wonders whether both tie requests to the right moving company.

Only the rebuilt one does so unaided. The user profile ID attributes a request to an end customer, and how the `AnthropicBedrock` client handles it depends on version. The latest version takes the ID the same way as the `bedrock-mantle` client, which in Python means a `user_profile_id` argument that ends up in the request body. An earlier version leaves the request unattributed unless you add the ID yourself.

Esra has two options for the pinned container: upgrade, or stay and add the ID manually. Before upgrading she checks which models need an earlier SDK version, in case the assistant uses one of them.